Tax season aside, December is the busiest month for a gift-finder app whose shoppers chat with Claude live through the Messages API. The developer holds back a large catalog-tagging job until January, assuming that all Claude traffic draws on one shared allowance.

The job can run now through the Message Batches API, which processes Messages requests asynchronously. Usage of the Batches API does not affect rate limits in the Messages API, so the tagging work leaves the shoppers' chat limits alone.

Batches do have limits of their own, of two kinds. One is based on HTTP requests to the Message Batches API. The other applies to the number of requests in need of processing. The developer should plan the tagging job with both in mind, covering how often the app calls the batch endpoints and how many requests it has waiting.